**Having a classifier bring people onto a pull request**

A Claude Approvals classifier can pick who reviews a change. Its prompt lists the people by login, and they should have write access, because the **Claude Approvals** check can wait for their approval in addition to the rule's `seats` count when an applicable rule reads the answer. The permission comes from the `reviewers` entry in `tools` in the classifier's `def.yml`, which allows 8 reviewers and lets the run remove those it added. If your policy file sits in a subdirectory, name such a classifier under `advisory` and nowhere else. Team and Enterprise organizations can use this in public beta.

```yaml
tools: [reviewers]
```